**Why is this count stuck at 5,000?**

*I chart `chats_count` per project from the Claude Compliance API. One very busy project has flatlined at exactly 5,000. It has `is_coordinated: true`, if that matters.*

It matters. A value of `true` marks a project in the new projects experience, and such a project holds remote sessions, where Claude runs the work, in place of chats. For these projects `chats_count` keeps its name but counts the sessions, and it counts only up to 5,000.

A reading of 5,000 can therefore mean that the count reached its ceiling, so don't rely on it as an exact total. Label the series as sessions in your chart too. A classic project, with `is_coordinated` set to `false`, bundles chats. The project endpoints are limited to Claude Enterprise organizations.